**Q: I keep landing in auto mode when I tab through modes in Claude Code. Can I take it out of the rotation completely?**

Yes. Turn on the `disableAutoMode` setting and Claude Code drops auto mode from the `Shift+Tab` cycle, so you can no longer switch into it that way.

The setting also covers how sessions begin. A session could be headed for auto mode for three reasons: you passed `--permission-mode auto`, a settings file asked for it, or the built-in default chose it. With `disableAutoMode` set, each of those sessions opens in `default` mode instead.

```json
{
  "disableAutoMode": "disable"
}
```